Tribe AI has two relationships with Anthropic: it is a partner and it is a Claude customer. Anthropic's case study says Tribe proves everything on itself first and then brings those patterns to customers. CEO Jaclyn Rice Nelson said that Anthropic was one of Tribe's early customers, and she summarized the history this way: "Tribe has gone from working for Anthropic, to working with Anthropic, to working with Anthropic's customers."